**The `mid-conversation-system-clear-at-2026-08-21` beta header**

`mid-conversation-system-clear-at-2026-08-21` is the Claude API beta header for turn-scoped system messages. With that beta, setting `clear_at` to `next_user_message` makes a system message render for the current turn only, after which it stays in history at no token cost. The header appeared in Anthropic's Claude changelog entry of September 1, 2026, which covered three betas for long conversations.

```
mid-conversation-system-clear-at-2026-08-21
```